Typing three headers and escaped JSON for every experiment is wearing on Oksana, who is trying out clue styles for a crossword app. She authenticates to the Claude API with an API key and wants a shorter way to send a message from her terminal.

The `ant` CLI, the command-line tool for the Claude API, sends a message with `ant messages create` and prints the JSON response. The model, token limit and message are passed as flags:

```bash
ant messages create \
  --model claude-opus-5-6 \
  --max-tokens 1000 \
  --message '{
    role: user,
    content: "Write three crossword clues for the word lantern."
  }'
```

Having an API key doesn't put the tool on her machine. People who authenticate with a key must still install the CLI first, for example with `brew install anthropics/tap/ant` on macOS. Once installed, it reads `ANTHROPIC_API_KEY` automatically.